**Q: Okay, so the customer's admin hit approve for our Linked billing app and the browser came back to us with some code. What am I supposed to do with it?**

Exchange it. In Linked billing, part of Claude Platform OAuth (beta), `auth.claude.com` follows an approval by redirecting the browser back with a one-time code, and the browser hands that code to your back end. Your back end then sends the code to `auth.claude.com` and receives two things: OAuth tokens and the ID of the connection, which is the tie between the customer's Claude organization and your app.

Once the exchange is done, Anthropic can charge the customer's organization for the requests your back end makes on that customer's behalf.